Unless calls already fail on every install, a departing cluster or host of a Claude Enterprise MCP tunnel keeps running until another one is shown to work. The proof is a `request completed` line with status `200` or `202` in a remaining install's `mcp-proxy` log. To produce it, an organization member opens their claude.ai connector settings, signs in to the connector with **Connect**, and has Claude use one of its tools, as many times as needed. This is the remaining-install test.